Suitability for scientific work, in Anthropic's account, comes from five design choices. Data stays loaded in persistent kernels, every artifact carries full provenance, a background reviewer checks claims against evidence, plans come before actions and permissions are visible, and biosecurity safeguards are built in. These five are the ones Anthropic names for Claude Science, its research app that covers planning research, running analysis, and explaining results through natural language.